**Claude Cowork and Claude Code in Claude Enterprise in AWS Marketplace**

Claude Cowork and Claude Code both appear under Claude Enterprise in AWS Marketplace on Anthropic's "Claude on AWS" page. Anthropic says that in Claude Cowork, Claude does research, builds polished, on-brand deliverables, and shows its work, while the user reviews, edits, and decides what ships. Claude Code is for engineers: it works in any IDE or terminal and supports refactors, debugging, test coverage, and legacy code.